A procurement lawyer reads an AI-drafted review of a vendor tool the business wants. It refers to a regulator's guidance and states the date a rule takes effect. Both sound plausible, and he wants to know how far to trust them.

When Claude runs the use-case-triage skill from Anthropic's claude-for-legal ai-governance-legal plugin, model-knowledge citations of this kind get the `[verify]` tag. The skill defines it as marking citations that are real but should be verified. It covers:

- specific delegated or implementing acts
- regulator guidance
- standards
- effective dates
- thresholds
- post-2023 amendments

`[verify]` is one of three tiers for model-knowledge citations, alongside `[settled]` for stable references and `[verify-pinpoint]` for specific article or paragraph numbers. As a lawyer-role user, he sees the `[verify]` tag inline and should confirm both the guidance and the date.